An infrastructure engineer frees up machines by having the Claude Code self-hosted runner let go of idle sessions. One morning a developer reports that a session was released overnight, with edits not yet committed, while a helper deep inside the task waited for approval.

The option involved is `--release-idle-session-min`. Claude Code 2.1.349 (December 16, 2026) changed it to also release a session that waits at a nested subagent's permission prompt. A nested subagent is one started by another subagent, and an unanswered prompt there no longer keeps the session from being released.

Since such a session may hold unfinished work, she saves uncommitted changes in a `post-session` hook. She adds that hook to every runner that uses `--release-idle-session-min`.